A teaching assistant has collected student projects that each expose tools for an AI model, some written in Ruby, some in Python and some in Node, and she wants to try every one from the terminal with the same chat program. The Ruby client from the Model Context Protocol (MCP) tutorial "Build an MCP client" (docs version 2026-07-28) runs against any MCP server. It needs Ruby 3.2.0 or higher, the `anthropic`, `dotenv` and `mcp` gems, and an Anthropic API key for chatting. She starts it with `bundle exec ruby client.rb` followed by the server's path:

```bash
bundle exec ruby client.rb path/to/server.rb # ruby server
bundle exec ruby client.rb path/to/server.py # python server
bundle exec ruby client.rb path/to/build/index.js # node server
```

The client connects to that server, lists its tools, and opens an interactive chat where she enters queries, sees tool executions and reads Claude's responses.